**Q: What's the setting to block user-installed mods in Claude Code? And can a developer just flip it back?**

The option is `allowManagedModsOnly`. It belongs to the built-in guard, a policy mod that Claude Code loads ahead of every mod a user installs (a mod is a plugin that runs code inside Claude Code). Put it in managed settings under `pluginConfigs`, keyed by `cc-plugin-sec-default@builtin`:

```json
{
  "pluginConfigs": {
    "cc-plugin-sec-default@builtin": {
      "options": {
        "allowManagedModsOnly": true
      }
    }
  }
}
```

A developer can't undo it from another settings file. Claude Code ignores the option in user, project, local, and `--settings` files, so if someone sets it in one of those, your managed value still applies.